`settings.instructions` is the String attribute of `anthropic_beta_claude_tag_slack_workspace`, in the Anthropic Terraform provider, that holds instructions for Claude in a connected Slack workspace. The text can be up to 8,192 characters long, and the count is taken after leading and trailing white space is trimmed. Either null or blank text clears the instructions.

```terraform
settings = {
  enabled      = true
  instructions = "Keep replies short."
}
```